A lever tested last deserves the same verdict it would have earned if tested first. That holds only when the point of comparison stays fixed, so on a Claude API workload each latency change outside the model, effort and thinking sweep is compared with the current setup and not with a growing pile of accepted changes. One measurement per lever is taken, following the workload profile's order and using the least costly method able to detect the effect. A measured latency search calls this stage "every other change once".